**Where has a repository been made available to Claude in Slack?**

An admin asking which Slack channels or workspaces give Claude a certain repository or connector is asking about attachments of a named set of access. Claude Tag calls such a set a Bundle. For each Bundle, the Claude Tag API reports the channels and workspaces where it is attached, though it omits Bundles that Claude Tag manages, such as one created for a channel. The API is a beta limited to Claude Enterprise organizations.